**I allowed a plugin version in claude.ai hoping to clear its warning. The API still says `warn`. Shouldn't it flip to `pass`?**

It won't. When a version's content scan already reads `warn`, allowing it in claude.ai leaves the `content_scan` object in the Claude Enterprise Plugins API exactly as it was.

Allowing makes a visible difference for a version whose scan failed: the API can then report that scan as `completed` with `warn`. Yours was already there. The `warn` isn't blocking anything, though. A version that is `completed` with `warn` is not withheld from members by the scan, and you can make it the served version. Members still need an installation setting that makes the plugin available to them.